The tax-season-organizer skill in Anthropic's Small Business plugin treats half of the self-employment tax as deductible in its quarterly estimate example. That half is subtracted from annualized net profit to produce adjusted net income, and adjusted net income is multiplied by an assumed federal bracket to estimate federal income tax. In the example's numbers, half of USD 20,064 is USD 10,032, USD 142,000 minus USD 10,032 is USD 131,968, and 22% of that is USD 29,033.